Every time her agency signs a new customer, Marisol sets up a separate child account in Zoom by hand, and she detaches it when the contract ends. She would like a script to do both jobs.

The permission that matches is `account:master`, one of Zoom's classic OAuth scopes, described as "View and manage sub accounts". According to the classic scopes reference in the Zoom plugin of Anthropic's knowledge-work-plugins repository, its associated APIs include "Create a sub account", "List sub accounts", "Get sub account details" and "Disassociate a sub account", which cover Marisol's two tasks. The same scope also lists "Update the account owner", "Update options", "Get plan usage" and "List upcoming renewal accounts". The remaining entries are "Get account's managed domains", "Get account's trusted domains", "Upload virtual background files" and "Delete virtual background files".